**Why a one-line prompt to a web agent uses thousands of tokens**

A short request such as "open the pricing page" can still show more than 6,000 input tokens before Claude has seen any webpage. Those tokens go to the tool use system prompt and the definitions of the browser's member tools. On Claude Sonnet 5 the amount is near 6,670, while the remaining supported models come in near 6,610. This overhead comes from declaring the browser use tool, `browser_toolset_20260801`, with its default members in a Messages API request.